**Claude Managed Agents, Legacy ZDR and HIPAA readiness**

Claude Managed Agents has no feature that is eligible for legacy zero data retention (Legacy ZDR) or HIPAA readiness, with one exception: self-hosted Managed Agents under Legacy ZDR. The platform features eligibility table lists features that relate to both the Messages API and Claude Managed Agents, but its values describe eligibility in the Messages API. A "Yes" in that table does not apply to Claude Managed Agents.